**Seeing which Claude Code sessions are working, waiting, or done**

With several interactive Claude Code sessions open, or one long task in progress, it is useful for the terminal itself to display whether each session is busy, waiting on you, or finished. Some terminals can, and no switch inside Claude Code needs flipping. Two conditions apply. Claude Code must be v2.1.295 or later, which `claude --version` confirms when run in your shell. The terminal must also implement the OSC 7501 Program Status Protocol, so consult its documentation for support and for where it displays the status.